**Does blocking memory deletes also pause uploads?**

New and edited memory files keep flowing to the store even when a self-hosted Claude Managed Agents (beta) worker is told never to delete. Remote changes keep arriving on disk as well. Only the handling of files that vanished from the sandbox changes with this setting, whether it is `"enabled"`, `"log_only"` or `"disabled"`. The setting is the delete-propagation option of the SDK's `EnvironmentWorker`: `memorySyncDeletions` in TypeScript, `memory_sync_deletions` in Python and `MemorySyncDeletions` in Go.

```typescript
new EnvironmentWorker({ client, environmentId, environmentKey, workdir: "/workspace", memorySyncDeletions: "log_only" })
```